**`request completed` in the `mcp-proxy` log of an added MCP tunnel host**

`request completed` with status `200` or `202` is the log entry to wait for after starting a Docker Compose host added to a Claude Enterprise MCP tunnel. Start the stack with this command:

```bash
docker compose up -d
```

Check the connection, then test the tunnel with tool calls until the entry shows in the `mcp-proxy` log of this particular host.